**Timeline: the end of setup for a bar candidate in the law-student plugin**

The law-student plugin in Anthropic's claude-for-legal repository begins with a skill named cold-start-interview. For a student preparing for the bar, its closing stages run in this order.

**Stage 1, before writing.** Claude is told to go back through every captured answer in order before committing the plugin config. The pass is meant to catch contradictions, drifted specifics and skipped gaps worth naming.

**Stage 2, writing.** The answers become the practice profile, the plugin's configuration file. With fewer than 10 shared materials it carries a LIMITED DATA note, which cautions that later skills still operate but give thinner outputs: the outline builder is missing the student's format, the exam forecast has thin signal on the professors, and the IRAC grader will not know the student's writing patterns.

**Stage 3, the capability list.** Unless a concrete first task was already named, Claude offers to show what the plugin does. Among the entries, `/law-student:bar-prep-questions` supplies MBE or essay questions drawn from the student's weak-subject list. `/law-student:flashcards` generates and drills cards by subject in Leitner buckets, promoting or demoting them from session to session. `/law-student:cold-call-prep` predicts a professor's questions for class and drills them.

**Stage 4, questions.** Bar prep mode applies when the role is "Law student studying for bar" or the student has said they are prepping for a bar exam. In that mode the skill sends Claude straight into questions, starting with which MBE subject worries the student most. If the student chose drill-me, the style built on hard questions and pushback, the script continues: "Okay. [Subject]. First question: [ask something about the subject]. Don't look it up."